A handler that wants a session's current name or configuration will not find those values in the notification it receives from Claude Managed Agents. It has to fetch the session with a `GET` request, since webhook events in this beta feature omit the full object and return only the event `type` and `id`. Leaving the object out keeps outdated values from arriving on a retry and holds down the size of every delivery.